An AWS access key ID, secret access key and session token, rather than an `Authorization: Bearer` header with an Anthropic API key, authenticate the example that archives a vault credential (beta) on Claude Platform on AWS. The key pair is passed as `--user "$AWS_ACCESS_KEY_ID:$AWS_SECRET_ACCESS_KEY"` and the token as `-H "x-amz-security-token: $AWS_SESSION_TOKEN"`. curl then signs the request because of the option `--aws-sigv4 "aws:amz:$AWS_REGION:aws-external-anthropic"`. The scheme in use is AWS SigV4.